**A note to a new finance analyst on reading Claude Enterprise cost by tag**

Welcome to the team. You'll be asked which cost center owns the spend of each claude.ai project, and project tags are how we answer. The feature is in beta for Claude Enterprise. We label projects with the codes that finance already uses, for example `cost_code` set to `CC-4410`, and reports group usage and cost by those labels. Here `cost_code` is the tag key, or category, and `CC-4410` is the value.

Three behaviors affect the numbers that you'll see.

First, a project can carry several tag keys but just one value under each. Market analysis has `cost_code` `CC-4410` and `team` `research`. Contract review has the same cost code and `team` `legal`. Group by `cost_code` and those two merge into the `CC-4410` total, while Hiring plans, coded `CC-2075`, stands as its own total.

Second, timing decides where usage lands. Usage counts toward the value that the project had when the usage occurred. If Contract review moves from `CC-4410` to `CC-2075` partway through a month, the earlier usage stays under `CC-4410`, and only usage after the change counts toward `CC-2075`.

Third, a tag key's setting controls which values can appear. A key marked **Predefined values only** in claude.ai (`allow_any_value: false` in the Admin API) accepts nothing outside its own list, which is how our `cost_code` key is set. A key marked **Any value** (`allow_any_value: true`), like our `team` key, takes any valid value that isn't archived.